Section's education and leadership teams each use Claude internally, according to Anthropic's case study on the AI workforce transformation company. The education team develops the framework and flow of presentation decks with it, for live lectures in Section bootcamp programs. The leadership team treats Claude as a strategic thought partner and gets its feedback on new initiatives and strategic plans.